# Questions and answers: looking before acting in the TypeScript Agent SDK

**Which tool has Claude investigate before it edits anything?**
That is `EnterPlanMode`. In plan mode, Claude researches and presents a plan ahead of any changes. The tool needs no arguments, so its input is `{}`. The matching tool for leaving the mode is `ExitPlanMode`.

**How does an agent see its whole task list?**
`TaskList` returns a snapshot of all tasks in the current list, and it also takes `{}`.

**What retrieves the details of one task?**
`TaskGet` does, given a `taskId`. The result is the task's full details, or `null` if no task has that ID.

**Are those two task tools always present?**
They are not. In Claude Code v2.1.268 and later, bundled with the TypeScript Agent SDK from v0.3.268, they come by default only with Claude Opus 4.7, Claude Sonnet 4.6, Claude Haiku 4.5 and earlier models. Other models, unrecognized model IDs among them, require an opt-in, and `CLAUDE_CODE_ENABLE_TASKS=0` replaces the Task tools with `TodoWrite`.

**How does an agent find and read MCP resources?**
`ListMcpResourcesTool` lists what connected MCP servers make available, and `ReadMcpResourceTool` reads one specific resource from a server. Listing works without naming a server, while reading needs both the server and the URI:

```typescript
type ListMcpResourcesInput = {
  server?: string;
};

type ReadMcpResourceInput = {
  server: string;
  uri: string;
};
```

**Do the tool names match the input type names?**
For the MCP pair they differ slightly. Code that compares tool names must use `ListMcpResourcesTool` and `ReadMcpResourceTool`, each ending in `Tool`, whereas the input types end in `Input` without that word.